**Q: Is my thumbs up/down feedback on Claude tied to my email when Anthropic uses it? And does it get merged with my chat history?**

No on both counts, for consumer Claude products such as Free, Pro and Max. Anthropic de-links your thumbs up/down feedback from your user ID, for example your email address, before the feedback is used. It also doesn't combine that feedback with your other conversations with Claude. Keep in mind that the feedback still contains the entire conversation that you rated, including any content, custom styles or conversation preferences, and Anthropic stores it in its secured back-end for up to 5 years.